**The lookup works but the logout doesn't**

A furniture maker's developer has a script that finds staff by email address in the company's Claude Enterprise organization. She reuses its key to force a salesperson out of Claude after a laptop goes missing, and gets a 403.

Her key carries `read:members`, which covers Admin API member lookups. The beta endpoint `POST /v1/organizations/users/{user_id}/sign_out` needs `write:members`, and 403 is its answer to a key without that scope. The organization's primary owner can create an Enterprise Admin API key with `write:members`, adding `read:members` so that one key handles both steps.

A 401 would point elsewhere: the key is absent from the request, invalid, or deleted. The endpoint also returns 401 for a key that was created for a parent organization and isn't bound to one organization, so she should check where the new key is created.